**One tool per task in an MCP server**

One tool per task is the design rule for an MCP server that wraps an existing API for Claude. Each tool matches something people ask Claude to do, and it calls every API endpoint that job needs. In a fictional room booking server, `find_available_rooms` uses both `GET /rooms` and `GET /bookings?day=`, while `book_room` uses `POST /bookings`. The endpoint `DELETE /bookings/{id}` gets no tool, since neither finding nor booking a room needs it. Four endpoints end up as two tools.